The Meeting SDK React Native 5-Minute Preflight Runbook, in the partner-built Zoom plugin for Claude, has eight numbered steps. The first five are confirmations: integration surface, required credentials, lifecycle order, event/state handling, and cleanup plus upgrade posture. Step six is a set of quick probes, step seven is a fast decision tree, and step eight lists source checkpoints, which are official Zoom docs and raw docs in the repository.